**Q: New admin here. After we migrate Claude Desktop to Claude Enterprise, how do tasks get to use each person's memory? Is it one switch I flip?**

It takes steps from you and from each user. As the admin, turn on both **Memory** and **Chat and Cowork unified** in **Organization settings > Capabilities**. Users then turn on memory for themselves.

**Chat and Cowork unified** has two more effects to know about. With it on, Claude Desktop moves each user's local projects to their Claude account, and it can move their scheduled tasks in the Claude tab to run in the cloud, in the background and without asking the user first. Where Anthropic has turned on the migration of memory for your organization, users need memory on before they first open Claude Enterprise.